Customers of a moving company get quotes from a chat window, and Claude works through rooms, distance and crew size to produce them. The product manager dislikes seeing Claude's working notes on screen and files a ticket: "Make it stop reasoning."

The complaint is about what users see, so stopping the reasoning is the wrong fix. When hiding thinking text is the only goal, set `display` to `"omitted"`. It is one of the display values in Claude's thinking configuration, and using it doesn't require turning thinking off.

Turning thinking off, by setting `thinking.type` to `"disabled"` or `"between_tools"` on the Messages API, changes the work itself: Claude answers with no reasoning first, and quality drops on tasks with several steps, such as a moving quote. The two approaches also don't mix in one request, because `thinking` takes no other field alongside either of those values.